**Advanced settings**, on a WorkOS OIDC connection, contains the WorkOS **ID token signing algorithm** option. Choosing ES256 there lets WorkOS accept ID tokens from Sign in with Claude (beta) that Anthropic signed with ES256, the default. The option shares its name with a Claude Console setting, but the WorkOS one only affects what WorkOS accepts. WorkOS documents it at https://workos.com/docs/integrations/oidc.